Lowering effort rescues a rejected no-thinking request on one model and does nothing on three others. If Claude Opus 5 returned a 400 for thinking off at `XHIGH` or `MAX` effort, dropping to `HIGH` or below makes the request valid. If the 400 came from Claude Opus 5.5, Claude Opus 5.6 or Claude Sonnet 5.6, no effort value helps, since these models always think. The Claude API Java SDK class behind both errors is `ThinkingConfigDisabled`, and on those three models it has to come out of the request.